**Do I have to page through Message Batches by hand?**

*I want to see every batch my team has submitted through the Claude Message Batches API. I assumed I'd need to write my own page-fetching logic in Python, and that `limit=20` would cut the loop off at 20 batches. True?*

Neither is the case. The list endpoint covers all Message Batches in your Workspace and does return them in pages, but the Python SDK requests further pages for you as your loop needs them:

```python
client = anthropic.Anthropic()

# Automatically fetches more pages as needed.
for message_batch in client.messages.batches.list(limit=20):
    print(message_batch)
```

Iterating over the return value of `list` is all it takes. When one page is used up, the SDK fetches the next, and the loop carries on.